**Base sandbox settings missing from a role policy**

An administrator who changes a single sandbox setting for one group on a Claude apps gateway drops all the other sandbox settings that the organization-wide `match: {}` policy defines, unless they are repeated in the group's policy. The fix is to copy over the remaining contents from the catch-all. This happens because a `sandbox` block in any managed policy besides `match: {}` in `gateway.yaml` substitutes for the catch-all's block instead of being merged with it.